**I have a talk to give and literally nothing written down, just ideas in my head. Do I need a document before Claude Slides can help?**

No files are required. You can begin a Claude Slides deck by pasting whatever rough notes you have into the conversation, or by speaking your ideas aloud with dictation or voice mode. Once Claude has heard what you want to say, ask it for an outline rather than jumping straight to slides. Read the outline, correct anything that is wrong or out of order, and then ask Claude to build the deck. The sequence is notes or speech, outline, corrections, deck.